**Q: Chatting with a colleague, we had an idea: put our long product manual in the prompt cache so it stops eating into Claude's context window. Would that free up room for the conversation?**

It would not. On the Claude API, a cached prompt prefix still occupies the context window, the total text the model can reference while generating a response. Prompt caching changes what you pay for those tokens, and it has no effect on whether they count. A manual of 60,000 tokens takes up 60,000 tokens of the window whether it is cached or not.

If space is the problem, use a context management feature. Server-side compaction (beta, for Claude 4.6 and later models and Claude Mythos Preview) summarizes earlier conversation, and context editing can clear old tool results.